**Q: I've always set temperature on every LLM call as a best practice. What temperature and top_p do you recommend for Claude Fable 5.2?**

Send neither. For Claude Fable 5.2 (`claude-fable-5-2`), the guidance is to omit all three sampling parameters: `temperature`, `top_p`, and `top_k`. Certain values of these parameters cause the request to fail with a 400 error, so the habit of setting them on every call can break your integration with this model.

Remove the three fields from requests aimed at Claude Fable 5.2, and check any wrapper or configuration file of yours that fills them in automatically. A request that leaves out `temperature`, `top_p`, and `top_k` carries no sampling value that could trigger the error.